The **resource name** of a Microsoft Foundry resource determines the endpoint that Claude Desktop on 3P (third-party) uses. After creating the resource in the Azure portal, the administrator records the name, and the app constructs the endpoint from it in this form:

```
<resource-name>.services.ai.azure.com
```

Routing the app to Microsoft Foundry through a gateway or proxy that the organization operates does not remove the need for the resource name. It is still required in that case.